Delete file in the Compliance API (Claude Enterprise only) removes one attachment from a project in the new projects experience, where a project is one ongoing conversation that Claude coordinates. It needs the file's current ID. Export the file first if it must be kept: once the call succeeds, the API stops returning the file and the stored content is then erased.